**I added `BETA_TRACING_ENDPOINT` to our project's Claude Code settings so the whole team would get detailed traces. Nothing arrives. Wrong place?**

Yes. Claude Code ignores `BETA_TRACING_ENDPOINT` in project and local settings. Set it in your shell, in user settings, or in managed settings.

The variable names the OTLP/HTTP endpoint for detailed beta tracing, and it works together with `ENABLE_BETA_TRACING_DETAILED=1`, so confirm that one is set as well. With both in place, logs and traces go to this endpoint instead of to your configured exporters. It is a redirect and not an extra copy, so plan for those exporters no longer being the destination.